A dispatcher at a courier company, Olek, has two gaps in his written delivery routine. It doesn't say what to do when a recipient has moved, and it gives no way to tell whether the routine is working. The standard operating procedure (SOP) template of `/process-doc`, from Anthropic's Operations plugin, covers both with tables.

```markdown
### Exceptions and Edge Cases
| Scenario | What to Do |
|---|---|
| [Exception] | [How to handle it] |

### Metrics
| Metric | Target | How to Measure |
|---|---|---|
| [Metric] | [Target] | [Method] |
```

The first table pairs each scenario with what to do, so "recipient has moved" would sit beside its handling instructions. The second lists each metric with its target and the method for measuring it.